# Enabling a federation rule for a workspace

In the Claude API, a workload identity federation (WIF) rule has a target service account and is enabled for a workspace through a beta endpoint called Add Federation Rule Workspace:

`POST /v1/organizations/federation_rules/{federation_rule_id}/workspaces`

The link that it creates between one rule and one workspace is called an enablement. The caller needs an OAuth access token with the `org:admin` scope, and both sides of the link, the rule and the workspace, have to belong to the caller's own organization.

Enablement is idempotent. If the rule is already enabled for the workspace, a second request hands back the enablement that exists. A successful call answers with status 200 and a `BetaFederationRuleWorkspace` object. The example response shows six fields: `created_at`, `created_by_actor_id`, `federation_rule_id`, `type`, `workspace_id` and `workspace_name`, where `type` holds the value `"federation_rule_workspace"`.

Enablement and membership are separate matters. When the rule is enabled, the API does not look at whether the rule's target service account is a member of the workspace. Membership counts later, at token exchange: an exchange into that workspace is rejected unless the target service account is a member. A rule can therefore be enabled successfully while exchanges into the workspace still fail. The default workspace is the special case, because the target service account is implicitly a member of it.